**Q: Which kinds of names should my system prompt tell Claude Fable 5.1 to look up when it runs at `low` effort?**

Two kinds: names the model doesn't confidently recognize, and names from areas that shift within months, such as AI models and developer tools. Claude Fable 5.1 at `low` effort leans toward answering from memory, so the instruction makes the name itself the thing to verify, because recognizing a name is different from knowing its current state. The rule holds even when the model has some background on the name. Anthropic's system prompt nudge gives the reason in its last sentence:

```text
This holds even when you have some background on it — partial background is exactly what makes an out-of-date answer sound authoritative, so familiarity is not a reason to skip the search.
```